**Is the game server really still down?**

Members of an online gaming community ask a chat bot about outages, and the bot has Claude read the publisher's status page. During incidents the page changes every few minutes, and the bot sometimes reports a problem that was already fixed. The same bot also reads old patch notes, which never change.

Claude's web fetch tool caches results, so returned content might lag behind the live URL. Its `use_cache` parameter, available on `web_fetch_20260309` or later, defaults to `true`. Setting it to `false` bypasses the cache and fetches fresh content. That setting belongs in two cases only: rapidly changing sources, and users who explicitly ask for fresh content. The status page qualifies. Patch-note requests should keep the default, because bypassing the cache increases latency. Azure-hosted Microsoft Foundry deployments do not offer cache bypass.